Helper briefs are the instructions a lead agent passes to the helper agents it starts in a Claude API team. Under Anthropic's elapsed-time technique, each brief closes with this sentence:

```
Time matters here: do not spend time that can be avoided, and the earlier a correct result is obtained, the better.
```

The identical wording also appears, after a blank line, at the end of the task in the agent's first `user` message. The technique's other part, an elapsed-seconds clock such as `[elapsed 252s]`, is shared: lead and helpers all read one clock.